The permission relay examples for Claude Code channels (research preview) show how a channel server forwards tool approval prompts, and their code imports a second package directly in addition to the MCP SDK. The Bun-based webhook channel project therefore installs two packages when its directory is created:

```bash
bun add @modelcontextprotocol/sdk zod
```

That second package is `zod`. The MCP SDK and a Node.js-compatible runtime remain the only hard requirement for a channel.